Claude Managed Agents keeps credentials out of the sandbox entirely by decoupling its architecture: the harness that calls Claude runs separately from the sandbox where code executes. Anthropic's Applied AI team contrasts this with running everything in one container, where the code Claude generates sits right next to the credentials. In that arrangement, a prompt injection could cause a token leak by convincing the model to read its own environment. The team notes that robust guardrails inside the same container can protect against this, but it calls the decoupled approach much more secure.